**Worked example: customer support emails with a generator and a verifier**

Anthropic's article on multi-agent coordination patterns uses a hypothetical support system to illustrate generator-verifier, a pattern in which one agent drafts output and a second agent checks it.

A customer ticket arrives. The generator writes an email reply from product documentation and the ticket's context, then passes the draft to the verifier. Three checks follow: accuracy against the knowledge base, tone against brand guidelines, and whether the reply addresses each issue raised.

Suppose the draft attributes a feature to the wrong pricing tier, or leaves one of the ticket's issues unanswered. The verifier rejects it and returns feedback naming that exact problem, and the generator uses the feedback to write a revised attempt. Rounds continue until the verifier accepts a draft as complete or the maximum number of iterations is reached.

Now suppose the generator can't fix what the verifier keeps flagging. The loop stalls and oscillates without converging. Anthropic says a maximum iteration limit combined with a fallback strategy prevents an infinite loop. In this system the fallback could be escalating the ticket to a human, or returning the best attempt with caveats.

The whole arrangement rests on an assumption that generation and verification are separable skills. Anthropic warns that the assumption can fail: if evaluating a creative approach is as hard as generating one, the verifier may not reliably catch problems.